A hiking-map service has Claude request shell commands that generate map tiles inside a virtual machine. One job consumes all the memory and fills the disk, and afterward nobody can reconstruct which command caused it.

Isolation is the first safeguard for the Claude API's bash tool (`bash_20250124`), because the application runs whatever command Claude requests. Two further controls address this incident:

- **Resource limits.** The application sets limits on CPU, memory and disk for the shell process, for example with `ulimit`.
- **Logging.** The application logs every command and its output, so that what ran can be audited.

Both are the application's job, since it owns the shell process while Claude only determines which command to run. With them in place, the tile job is held to its limits and the log identifies the command responsible. They supplement the container or virtual machine and do not replace it.